**What decision logic should a worker follow after a 404 on an artifact version or generated file?**

*I'm coding the handler for our Compliance API download job.*

Start by calling Get chat messages for the chat that the ID came from. Then take the first branch that matches:

1. **The chat's `deleted_at` is populated, or a `claude_chat_deleted` activity names the chat.** The content is gone, so remove the ID from your queue.
2. **The lookup returns 404.** Handle it as a chat-not-found error. A chat deleted by your organization's retention policy leaves no `claude_chat_deleted` activity.
3. **The chat isn't deleted.** Confirm the ID against the `generated_files` and `artifacts` arrays on the chat's messages. A file that no longer appears there might have been deleted on its own.